The built-in `gh` is something Claude Code can provide on a self-hosted runner whose image lacks the GitHub CLI, so that Claude can still open pull requests, comment, and read CI results. It is meant for runners using Anthropic-managed git (the Anthropic git proxy) and needs Claude Code v2.1.287 or later in the runner image. Only one command is supported: `gh api`, which calls GitHub's REST API. Self-hosted environments are in public beta on Team and Enterprise plans.